Friday evening, a developer at a language-learning startup is about to leave an agent migrating lesson files over the weekend. During test runs it sometimes stopped and waited for a yes or no, so she drafts a shortcut that says yes to everything.

That shortcut is the wrong one. Her agent runs on Claude Platform's Managed Agents with the toolset's `auto` permission policy (Go SDK 1.72.0 and later), and under that policy a tool call can pause for the developer's approval. The reply comes from her Go code: the loop that streams the session's events answers the paused call with `allow` or `deny`.

Code should never answer `allow` to every paused call. For the weekend run, with nobody watching, her loop should answer `deny`. On Monday, with someone at the keyboard, that person can look at a paused call and decide.